**Effort is set, but the amount of thinking is still off. Can the system prompt help?**

*I picked a level for my Claude API app and it's close, though not quite right across the conversation.*

Yes. When Claude's adaptive thinking (its per-request decision about whether and how long to reason) still runs too short or too long at your chosen effort level, add a line to the system prompt. It applies to every turn.

For more thinking:

```text
This task involves multistep reasoning. Think carefully before responding.
```

For less thinking:

```text
Thinking adds latency and should only be used when it will meaningfully improve answer quality, typically for problems that require multistep reasoning. When in doubt, respond directly.
```

Asking for less thinking can lower quality on tasks that need reasoning.